**inferenceMaxTokensPerWindow**

`inferenceMaxTokensPerWindow` limits how many tokens each user can consume per window on each device in Claude Desktop on 3P (Claude Desktop on a third-party provider). It does nothing unless `inferenceTokenWindowHours` is set as well. Cached tokens aren't counted toward the limit, so the setting doesn't cap the bill from the provider. This deployment has no seats and no claude.ai spend limits, and budgets, alerts, and quotas come from the cloud provider.